**Normalized coordinates and why to avoid asking for them**

Normalized coordinates express a position on a fixed scale, such as 0 to 1000, instead of in pixels. Claude does poorly with them, so a Claude API prompt should request absolute pixel coordinates. The advice is not tied to an image tier: it holds for Claude 4.7 and later models and for other models. If your application needs normalized values, calculate them in your own code from the pixels Claude returns. On a processed image 1456 px wide, x = 728 corresponds to 500.